**Set up with Claude** is a button in the **New environment** dialog for Claude Code cloud environments, the configurations that cloud sessions run in. Selecting it fills in a message for you, and sending that message has Claude propose settings for the new environment. An existing personal environment is changed a different way: start a cloud session that uses that environment and ask Claude there. This prompt, for instance, requests access to a package registry:

```text
The build can't reach our package registry. Update this environment so it can.
```